Bence Nagy, Staff Engineer at the cybersecurity company Semgrep, stated the goal behind Semgrep's open-source Model Context Protocol (MCP) tool in Anthropic's case study of the company. The tool enables AI assistants like Claude to scan their generated code for vulnerabilities before delivering it. Nagy said: “We want to create a world where you can build an entire project with AI and be confident it’s secure and functional.”